**Comparison: `transform_schema()` and `client.messages.parse()` in the Python SDK**

Two names in the Python `anthropic` package come up when preparing Claude structured outputs, the feature that holds a response to a JSON schema. They differ in what happens to the schema.

| | `transform_schema()` | `client.messages.parse()` |
|---|---|---|
| What happens to the schema | It is returned in transformed form | It is sent to the API |

Because `transform_schema()` hands the schema back, there is a moment between transformation and request in which a developer can read the result and change it. The function takes either a raw JSON schema or a Pydantic model.

The transformation addresses a specific limit. The Claude API does not support every JSON Schema feature, and a schema that contains an unsupported one gets a 400 error. `transform_schema()` moves constraints that the API doesn't support, such as `minimum`, into the descriptions of the fields they applied to.

```python
from anthropic import transform_schema

raw = {
    "type": "object",
    "properties": {"seats": {"type": "integer", "minimum": 1}},
    "required": ["seats"],
    "additionalProperties": False,
}

schema = transform_schema(raw)
print(schema)  # review, and edit if needed

output_config = {"format": {"type": "json_schema", "schema": schema}}
```

No request has been made at this point. The `output_config` value is then passed to `client.messages.create()`. While reviewing the printed schema, confirm that each object has `additionalProperties` set to false, since a raw schema needs that setting on every object before it is sent.